The Observability Agent in Anthropic's claude-cookbooks repository, built with the Claude Agent SDK, answers a question in a fixed sequence. The user first sends a query about a repository. The agent connects to the GitHub MCP server via Docker and requests data. The MCP server fetches the information from the GitHub API and passes the results back, and the agent displays the answer to the user.

```
User->>Agent: Query about repo
Agent->>MCP: Connect via Docker
Agent->>MCP: Request data
MCP->>API: Fetch info
API-->>MCP: Return data
MCP-->>Agent: Process results
Agent-->>User: Display answer
```